A researcher suspects her collection of skills is taking a noticeable slice of every Claude Code turn. She started opening skill files one by one and counting characters to guess which ones were the biggest.

Claude Code has a command for this. Running `/doctor` shows how much context the skill listing uses and which skills contribute most to it. The skill listing is the list of skills and their descriptions that Claude sees on each turn, capped at a share of the context window set by `skillListingBudgetFraction` (default `0.01`). With the `/doctor` output in hand, she can see the largest contributors and decide whether to raise that fraction or lower `skillListingMaxDescChars`, which caps the characters shown per skill.